**How do I get my whole team onto the same Claude Code setup?**

*I just joined a small team, and everyone has different Claude Code permissions. Can we standardize this somehow?*

Put the shared configuration in `.claude/settings.json` inside the project and commit that file to your git repository. Anyone who clones the repository then picks up the same permissions, hooks, and plugin settings.

Two caveats apply. Part of what you commit stays inactive for a teammate until that person trusts the folder in Claude Code. A few settings keys also never take effect when they come from a file in the repository. If a colleague reports that a committed setting does nothing, those two causes are worth checking. Teammates who need personal exceptions can override the shared file in their own `.claude/settings.local.json` without making a commit.